**Controlling web search or code execution by role in Claude Enterprise**

To decide which members get web search or code execution in a Claude Enterprise organization, don't look among the connector permissions. Setting connectors to "Blocked" in a custom role has no bearing on these tools, because connector permissions cover just the connectors the organization added. Web search and code execution are built-in features, and a custom role controls them on its Capabilities tab.